**Q: I'm new to agentic coding. Did Cognition see any concrete difference between Claude Fable 5 and older models on migration work?**

It did. On one database migration at Cognition, the company behind the AI software engineer Devin, a prior Opus model technically finished the job but introduced a series of subtle bugs along the way. That matters because code written by Devin has to be reliable and production-ready. Claude Fable 5 went about migration work differently. On a migration that had tripped up earlier models, it first stated the invariants it would hold itself to, meaning the conditions that had to stay true throughout the work, and then it executed against them.